PowerShell is where Claude Code runs a hook on a Windows device without Git for Windows, provided the hook sets neither `shell` nor `args`. Hooks are actions that run at set points in a session, for example to log each prompt or block a tool call. In Claude Desktop on 3P, hooks in tasks follow the same rule, and they run on the device itself, not in the virtual machine.